**Q: Silly idea maybe, but when the Claude API says it's overloaded, would pointing my request at another model do anything?**

It's a sound idea. Using a different model is one of the ways to work around a 529 Overloaded error (`overloaded_error`), and Haiku is often less loaded. "Often" is the operative word: it is a tendency and not a guarantee that the call will succeed.

A 529 is caused by high API demand or by service capacity being reached. Retry with exponential backoff first. If the 529s continue and your task can run on another model, changing the `model` value is a reasonable fallback. Spreading requests over time and queuing them are the other options.